The Claude for Teachers page pictured in Anthropic's changelog shows two cards, one titled "Plan a lesson" and the other "Build a rubric". Each card has a "Try in chat" option. The picture accompanies Anthropic's announcement that Claude for Teachers, with its premium Claude capabilities and library of teaching skills, is free for verified K-12 educators in the US.